**Adding a marketplace from an internal git host in Claude Code**

A plugin marketplace (a catalog of plugins) kept on your organization's internal git host needs its full URL, such as `git@git.example.com:owner/repo.git`, when the managed allowlist permits that host by hostname. Passing only the owner and repository names resolves to github.com, so the enterprise policy blocks the request even though the internal host is permitted. Claude Code flags this case with a `Tip:` in the refusal, noting that the `owner/repo` shorthand assumes github.com.